A long list of tool definitions adds input tokens to a Claude API request even when the task uses few of them. Deferring a GitHub MCP server's toolset cut cost by 20% in Anthropic's tests, and a setup with 500 definitions attached became 45% cheaper. Response time neither improved nor worsened, and accuracy landed in the same range as before. The feature behind these results is tool search, whose claim of no quality cost covers tools the task never needs.